Units of work × per-unit estimate: that multiplication, written out where it can be seen, is how a large code migration should be budgeted. The thing to avoid is a "vibes number," a figure with no such calculation shown behind it. This budgeting advice comes from the README of the Claude Code Migration Kit, a starter kit for running large-scale language migrations with Claude Code.